**Worked count: how many issuers, rules and service accounts?**

*Problem.* A company runs two SPIRE trust domains, `prod.example.com` and `staging.example.com`. Production has an `inference` namespace in which four workloads should all act as the same Anthropic service account, and an `evals` namespace with one caller. Staging has a single worker. All of them will reach the Claude API through Workload Identity Federation, where a federation issuer tells Anthropic whose signing keys to trust and a federation rule maps matching JWT-SVIDs (SPIFFE identity tokens) to a service account.

*Issuers: two.* A SPIRE trust domain has signing keys and an OIDC Discovery Provider of its own, so each domain is registered separately.

*Rules and service accounts: three of each.* Every namespace receives its own pair, which is preferred over stretching one rule across namespaces.

| Rule | Issuer | `subject_prefix` |
|---|---|---|
| Production inference | production | `spiffe://prod.example.com/ns/inference/*` |
| Production evals | production | `spiffe://prod.example.com/ns/evals/sa/runner` |
| Staging worker | staging | `spiffe://staging.example.com/ns/inference/sa/worker` |

*Why the issuer column reads this way.* A rule is bound to the issuer that owns the SPIFFE IDs it matches. The staging rule matches staging IDs, so its `issuer_id` names the staging issuer.

*Why the prefixes differ.* `subject_prefix` has three useful widths. A complete SPIFFE ID without a trailing `*` pins one workload, which suits evals and staging. A prefix ending at the namespace segment takes in everything registered under that namespace, which the four inference workloads need. The third width, `spiffe://prod.example.com/*`, would cut the production rules to one, but it matches every workload in the trust domain. The aim is the narrowest scope that fits, so it goes unused here. Each rule also requires `audience`.